**`client_aborted`: the client left before the reply finished**

`client_aborted` explains one kind of gap in a Compliance API local session transcript, the Claude Enterprise record of a session run on a user's machine. It is the `provenance.reason` given when the client dropped the connection or canceled the request while the response was still incomplete. The message has `provenance.type` `content_unavailable` and an empty `content` array. User-role turns never carry this reason; it is limited to assistant turns. Whatever portion of the reply had already streamed to the client is left out.